A data engineer at a furniture retailer keeps getting the same complaint: when the company's chat-based analytics assistant cannot reach the warehouse, nobody can tell what went wrong.

Clement Peng and Lily Zhao, of Anthropic's Data Science and Data Engineering team, addressed this in their August 13, 2026 article on running Claude Tag as a Slack data analytics agent. Their fix is to document the connection path inside the skill, the markdown file of instructions that Claude references. Anthropic's warehouse skill has a dedicated section covering how the agent connects (CLI, direct API, or an MCP server) and exactly how authentication works on each path.

With that written down, the agent can explain its own constraints and fail cleanly: "I can't reach the warehouse from this surface; here's why". The confusing alternatives are a query silently hitting the wrong project, or an auth prompt relayed somewhere it shouldn't be.